A backend developer glances at the line above her Claude Code prompt and sees one fill level, then notices Claude Code's own warning showing a higher one. She wonders which number is broken.

Neither is. The line comes from Token Weather, a mod in the anthropics/claude-code-playground repository that shows a forecast of the context window. Its percentage is tokens divided by the full window of the session's model. Claude Code's "context used" notice counts against the auto-compact point instead, and that point is lower than the full window, so the two figures can differ.

The mod's README records an example from testing: the Token Weather band read 81% when the Claude Code notice read 90%. She can read the band as the share of the whole window in use, and the notice as progress toward auto-compact.